A school-cafeteria meal planner runs on a Compose stack that was customized months ago with a second Compose file and its own project name. The person recovering it from a full disk today isn't the one who set it up, and wonders whether the plain restart commands are enough.

Self-hosted Claude Managed Agents on Docker Compose needs two settings in that terminal first. If the stack uses extra Compose files, `COMPOSE_FILE` must list every file, including `docker-compose.yml` itself and any `docker-compose.override.yml`. For example:

```bash
export COMPOSE_FILE=docker-compose.yml:docker-compose.egress.yml
```

If the stack has a custom project name, export it as `COMPOSE_PROJECT_NAME`. In the same terminal, also run `unset ANTHROPIC_BASE_URL ANTHROPIC_API_KEY ANTHROPIC_AUTH_TOKEN`, or the server uses those values for model calls. Then run `docker compose restart postgres` and `docker compose up -d` from the Compose directory.